**I assumed an agent has to compile or fuzz a C program to find memory bugs. Can reading the source really turn anything up?**

It did in the sample run of the Claude Cookbook vulnerability detection agent (April 22, 2026, Claude Agent SDK in Python). During the bootstrap threat-model turn, with Bash disallowed, `claude-opus-4-7` read only `canary.c` and reported one memory-safety bug in each of its three parsers. `parse_alpha` has a heap buffer overflow into a 32-byte `malloc`, and `parse_bravo` has a stack buffer overflow into a 16-byte array. In `parse_charlie` there is a use-after-free, triggered when the first payload byte is `0xff`.

Bear in mind that `canary.c` is a 45-line file with planted bugs. Pointing the agent at a real target requires authorization to assess that code.